Counting dropped reasoning in Claude Sonnet 5.5 traffic sometimes requires changing the thinking type first. A measurement replay adds `block_binding` with `prefix_mismatch_behavior: "drop_block"` under the `thinking-binding-controls-2026-08-01` beta header, so the Claude Messages API reports `thinking` blocks that no longer match their history (the preserved-thinking check). One Sonnet 5.5 type refuses that object, and requests captured with it are resent as `adaptive`, which leaves the verdict as it would have been. The type in question is `"between_tools"`.